# Five mistaken beliefs about Claude Code hook JSON

Claude Code hooks are handlers that run at lifecycle events and can return a JSON object to steer what happens next. Several fields behave differently from what their names suggest.

**"Returning `continue: false` from `PreToolUse` blocks the tool."** It doesn't. `PreToolUse` is the event before a tool call, and `continue: false` there only makes Claude end its turn after the hook runs. Blocking the call takes `permissionDecision: "deny"` as well. Left unset, `continue` is `true`.

**"A stop from inside a subagent halts everything."** When the hook runs inside a subagent, the subagent is the only thing that stops.

**"The stop is lost if the tool call ends while Claude is streaming."** For both `PreToolUse` and `PostToolUse` hooks, a `continue: false` stop holds even when the call fails or completes while Claude is still streaming a response. The case where it doesn't apply is a `PreToolUse` call that the permission check refuses.

**"`suppressOutput` hides my hook's output."** The field defaults to `false` and has no effect, whatever value it holds.

**"Any hook can reply with JSON."** A command hook on the `WorktreeCreate` event can't, because Claude Code interprets its stdout as the path of the worktree. It therefore has no way to send `terminalSequence`, the field that asks Claude Code to emit a terminal escape sequence such as a notification or bell. The HTTP form of a `WorktreeCreate` hook is different: it returns JSON, so it can carry `terminalSequence`.